# How to work with the shell environment that Claude Code gives its commands

**Keep a virtualenv or conda environment active.** Write a shell script with the activation and any exports, then point `CLAUDE_ENV_FILE` at it. Claude Code runs the script's contents before each Bash command, in the same shell process, so the command sees everything the script exported.

```bash
# /home/you/project/claude-env.sh
source /home/you/project/.venv/bin/activate
export APP_ENV=test
```

```bash
export CLAUDE_ENV_FILE=/home/you/project/claude-env.sh
claude
```

PowerShell commands receive the file's variables too, starting with Claude Code v2.1.296 and only under certain conditions. The file is not always static: SessionStart, Setup, CwdChanged and FileChanged hooks also populate it dynamically.

**Find the parent process.** From v2.1.214, Claude Code puts its own process ID in `CLAUDE_PID` for the subprocesses it spawns, which are Bash tool commands, PowerShell tool commands and hook commands. A script can read it to identify or deliberately signal Claude Code:

```bash
ps -p "$CLAUDE_PID"
```

On Linux the Bash tool's shell integration uses the same variable as a guard, refusing a `pkill` pattern that would match the Claude Code process itself.

**Put scratch files in the right place.** Each background session has `CLAUDE_JOB_DIR` set to its own `~/.claude/jobs/<id>` directory, and the session's shell commands inherit the value. Write temporary files under `$CLAUDE_JOB_DIR/tmp`, where Claude's `Write` and `Edit` calls run without a permission prompt. Deleting the session removes the directory, so copy anything you want to keep to another location first.